A developer building a small triage script wonders which pieces of an issue are worth pulling before judging it. Reading only the title and opening post, he keeps missing later replies that change the picture.

The review-issue command in the anthropics/claude-cookbooks GitHub repository (`.claude/commands/review-issue.md`) begins by gathering the issue's details, comments included, with one GitHub CLI call:

```bash
gh issue view $ARGUMENTS --repo anthropics/claude-cookbooks --json number,title,body,author,labels,state,comments,createdAt
```

Here `$ARGUMENTS` stands for the issue number given to the command. The `--repo` flag points at anthropics/claude-cookbooks, and `--json` requests eight fields: `number`, `title`, `body`, `author`, `labels`, `state`, `comments` and `createdAt`. This is step one of the command, so Claude has the discussion, the current labels and the issue's state in hand before it classifies anything.